Three things have to be in place for a request to a Claude Tag Bundle's credential endpoints. The organization must be a Claude Enterprise organization, since the Claude Tag API is available to no other kind. The request must carry an Enterprise Admin API key. It must also carry the Claude Tag API headers. The API has beta status, and the value of its beta header is `experimental-claude-tag-2026-10-21`.